Trying requests in the Claude Console playground, building with the Claude Agent SDK, running Claude Managed Agents, and calling the Claude API directly can all be paid for from one source: the monthly API credits that come with a Claude Max, Ultra, or Team plan. The Claude Platform is the only place where those credits can be spent.